The PHP SDK and the Kotlin SDK for the Model Context Protocol (MCP) are both official, and the 2026-07-28 MCP documentation classifies both as Tier 3. Their GitHub repositories are modelcontextprotocol/php-sdk and modelcontextprotocol/kotlin-sdk. A tier reflects an SDK's feature completeness, protocol support and maintenance commitment. Both SDKs still support creating MCP servers and building MCP clients, as all official MCP SDKs do.